# Incident review: the reasoning panel went blank after a model upgrade

**Summary.** In this example scenario, a database planning tool built on the Claude Messages API shows users a summary of Claude's thinking beside each answer. After the tool moved from Claude Opus 4.6 to Claude Opus 5.6, that panel was empty.

**Original configuration.** Claude Opus 4.6 (`claude-opus-4-6`), like Claude Sonnet 4.6 (`claude-sonnet-4-6`), thinks only when `thinking` is set, and it accepts adaptive thinking or legacy manual extended thinking. The tool sent `{"type": "adaptive"}`, which lets Claude decide when and how much to think, and never set `display`.

**Cause.** The `display` field controls what each `thinking` block returns, with `type: "adaptive"` or `type: "enabled"`. Claude 4.6 and earlier models default to `"summarized"`, so the tool had received summaries without asking. On Claude 4.7 and later models and Claude Mythos Preview the default is `"omitted"`, which leaves the block's `thinking` field empty.

**Fix.** The request, in the Anthropic Python SDK, now names the display mode:

```python
import anthropic

client = anthropic.Anthropic()

response = client.messages.create(
    model="claude-opus-5-6",
    max_tokens=16000,
    thinking={"type": "adaptive", "display": "summarized"},
    messages=[
        {
            "role": "user",
            "content": "Plan a no-downtime move of a 2 TB orders table.",
        }
    ],
)

for block in response.content:
    match block.type:
        case "thinking":
            print(f"\nThinking summary: {block.thinking}")
        case "text":
            print(f"\nResponse: {block.text}")
```

Shell scripts got the equivalent change: the YAML passed to `ant messages create` carries a `thinking` key with `type: adaptive` and `display: summarized`.

**Rejected proposal.** One engineer suggested stripping empty `thinking` blocks from the conversation history. The team declined, since a block must be passed back to the API even when its `thinking` field is empty.